One shared helper in a knitting-pattern explainer sends the same header and version string whether it runs on an Azure VM or on App Service. Its job is to fetch the managed identity's Microsoft Entra token, which Workload Identity Federation exchanges for Claude API access, but the two Azure endpoints expect different requests.

| Platform | URL | Header | `api-version` |
| --- | --- | --- | --- |
| VMs, VM Scale Sets | `http://169.254.169.254/metadata/identity/oauth2/token` | `Metadata: true` | `2018-02-01` |
| App Service, Functions, Container Apps | value of `IDENTITY_ENDPOINT` | `X-IDENTITY-HEADER` | `2019-08-01` |

The first URL is Azure Instance Metadata Service (IMDS), which the second group of platforms cannot reach. `X-IDENTITY-HEADER` takes its value from the `IDENTITY_HEADER` environment variable. When a resource has several user-assigned identities, adding `client_id=<IDENTITY_CLIENT_ID>` to the request parameters selects one, and Azure recommends always specifying it.